While tidying a device profile, a systems engineer at a logistics company wrote out an explicit "off" for a Claude Desktop option that had been blank, expecting no change. The next morning, a tool bundled with the company's own plugin had stopped running.

The option was `isDesktopExtensionEnabled`, which controls whether Claude Desktop loads desktop extensions (`.dxt` and `.mcpb` files). In Claude Desktop on 3P (third-party deployments), unset and `false` are not equivalent. An explicit `false` also stops plugins' `.mcpb` bundles, the organization's own included. Leaving the key unset in a third-party deployment keeps desktop extensions off but does not stop those bundles, so the engineer should remove the value.

An explicit `false` has one more effect. Hooks still run, but they cannot check actions through a stopped server, and by default those actions go ahead.